**Q: I assumed I always have to create an MCP tunnel in the Claude Console before deploying. True?**

Only for manual provisioning, which always begins with a tunnel made in the Console. With programmatic access, where the host authenticates through Workload Identity Federation, the setup component (the `setup` service in the Docker Compose deployment) can make the tunnel itself. The `TUNNEL_ID` environment variable decides what happens. Leave it unset and the setup component creates a tunnel. Set it to the ID of a Console-created tunnel and the component attaches to that one:

```bash
export TUNNEL_ID=tnl_...   # set to attach to an existing tunnel
```

This applies to MCP tunnels on Claude Platform, which are in research preview and need an access request.